After six years as product counsel at one company, Lena opens her own practice and signs two clients. She used Anthropic's ai-governance-legal plugin, from the claude-for-legal repository, in her old job and never saw a way to separate one client's work from another's.

She never saw it because matter workspaces, which keep each client's or engagement's context apart, are off by default in that plugin. In-house users run at practice level only. Workspaces turn on in two ways. The cold-start interview, the plugin's first-run setup conversation, enables them for private-practice users. Alternatively, the user edits the `## Matter workspaces` section in the practice-level profile, stored here:

```
~/.claude/plugins/config/claude-for-legal/ai-governance-legal/CLAUDE.md
```

Lena can edit that section herself, or re-run the interview with `/ai-governance-legal:cold-start-interview --redo` and select a private-practice setting.